When a customer goes quiet after receiving something, a support agent can send a brief nudge with three parts: a reminder of the item sent and its date, a short recap of what the agent needs or is offering, and an invitation to suggest a better time to reconnect if the present moment doesn't suit. This message is the template for following up after silence in `/draft-response`, a skill of the customer-support plugin found in Anthropic's knowledge-work-plugins repository.